Claude Console sign-in, the browser login that Claude Desktop on 3P offers when the Claude API is its inference provider, requires devices to reach these hosts:

* `api.anthropic.com`
* `platform.claude.com`
* `hcaptcha.com`
* `*.hcaptcha.com`
* `challenges.cloudflare.com`

If users sign in to Claude Console with single sign-on, three more hosts are needed: `api.workos.com`, `auth.workos.com`, and `sso.claude.com`.